The hospitality software team behind a hotel booking engine keeps a hand-edited spreadsheet of which Claude costs belong to which property. A developer wants to replace it with an automated pull, but her first script, built on an SDK installed months ago, isn't behaving.

The feature she needs is the Usage and Cost Analytics API's reporting by project and project tag. It can group or filter usage and cost by the project it occurred in, or by a tag value attached to that project. This capability is in beta and uses the beta header `analytics-usage-cost-2026-08-24`.

Before she digs into error messages or odd-looking rows, the first troubleshooting step is to check her tooling. Anyone calling these reports through an Anthropic SDK or the `ant` CLI should confirm they are on the latest version, then retry the request.